Troubleshooting a failed Claude API call with Anthropic support is easier with the request ID from the response headers. In the Anthropic Go SDK, that ID arrives on the error itself as `RequestID`, next to the `StatusCode`, the error body's JSON, and the underlying `*http.Request` and `*http.Response`. The type that bundles all of these is `*anthropic.Error`, returned for any non-success status from the API.

```go
var apierr *anthropic.Error
if errors.As(err, &apierr) {
	fmt.Println(apierr.StatusCode, apierr.RequestID)
}
```